**Q: My understanding is that Anthropic's procedure-coding skill normally gives just one E/M code per encounter. Is that right?**

Yes. The procedure-coding skill in the anthropics/healthcare repository allows one evaluation and management (E/M) code per encounter unless a separately identifiable service is documented. E/M refers to the visit itself, which may be an office, emergency, observation, inpatient or consultation visit.

One add-on is also worth knowing about. When the visit is for ongoing management of a single serious or complex chronic condition, the skill says the complexity add-on may apply alongside the office E/M code. The wording is "may apply", and it is tied to the office E/M code in particular.